**Q: The initiating-coverage skill's chart code has revenue and margin arrays already filled in. Those are real company figures I can plot as they stand, aren't they?**

They are not; the numbers are illustrative sample data. Step 2 of Task 4 (Chart Generation) in the initiating-coverage skill, from the equity-research plugin in anthropics/financial-services, is where you extract your own data into Python. It covers revenue by product and by geography from the Task 2 financial model, either read from Excel or defined manually. It also covers gross, EBITDA and free cash flow (FCF) margin series, and discounted cash flow (DCF) sensitivity data from the Task 3 valuation. A sample line shows the shape:

```python
gross_margin = [58.0, 59.2, 60.5, 61.8, 63.0, 64.5, 66.0, 67.0, 67.5, 68.0]
```